**Adapting an Azure key script for Google Cloud**

Someone converting a Python script that adds an Azure Key Vault key to Claude Platform into one for Google Cloud KMS has to change a value whose field name stays the same. The Azure version of this customer-managed encryption key (CMEK) call supplies the bare key name. The Google Cloud version supplies the whole resource path, including project, region, key ring, and key. Both values travel in `key_name` inside `provider_config`, and `type` decides which form applies.

```python
provider_config={
    "type": "gcp",
    "key_name": "projects/<your-project-id>/locations/<region>/keyRings/<your-keyring-name>/cryptoKeys/<your-key-name>",
}
```